A script that needs Claude to read a PDF from the local filesystem can begin by placing that PDF in the Files API. In Ruby, the script loads the `pathname` library, turns the filename into a `Pathname` so that it is opened as a path, and declares the PDF content type. `Anthropic::FilePart` holds these values and `client.files.upload` sends them, using Anthropic Ruby SDK 1.64.0 or newer.

```ruby
require "pathname"

pdf = Pathname("report.pdf")
file = client.files.upload(
  file: Anthropic::FilePart.new(pdf, content_type: "application/pdf")
)
```